On a recruiting platform's dashboard, a job-post drafting task is marked "in progress" whenever its session status is `running`. One task stayed that way well after the agent's turn had ended in an error.

The session uses async tools in Claude Managed Agents (beta, header `managed-agents-2026-04-01`). With this feature the agent makes its tool calls from short scripts that it writes, so it can keep working while the calls run. A model refusal or an error can stop the agent while those scripts stay open, and the open scripts can keep the session `running`.

A `running` status therefore doesn't prove that the agent is still active. Besides `stop_reason`, the dashboard's client should read `stop_details` (`stopDetails` in Java and PHP, `StopDetails` in C# and Go) on idle events, and it should read `session.error` events to notice the failure.